**When a user exits a Zoom Video SDK session in a macOS app, I assume there's teardown to do beyond just leaving. Correct?**

Correct. In the macOS lifecycle described by the Zoom plugin, the partner-built Claude plugin for Zoom integrations in Anthropic's knowledge-work-plugins repository, leaving comes with cleanup work. The last step of the operational sequence is "Stop media and release resources on leave." The flowchart shows "Leave session" followed by one more stage, "Cleanup windows and SDK resources", which ends the lifecycle. Taken together, the app stops its media when it leaves and cleans up both its windows and the SDK's resources.